A physiotherapy clinic's office manager, Devon, has noticed that the clinic's site gets few visits and that even fewer visitors book an appointment. He wants help with both problems inside Claude. The Ploy plugin in the Claude marketplace addresses this situation. Ploy is an AI marketing platform, and its listing says it is used in Claude for three things: building and improving a website, growing its traffic, and turning more visitors into customers. Devon's low visit count falls under traffic, and his low booking rate falls under converting visitors. One condition applies before any work begins: the listing says to connect a Ploy account to get started. Devon therefore needs to add the plugin to Claude and connect a Ploy account.